**Workers that report outcomes as return values**

Each worker thread in the corrected scraper hands back a dict and writes to nothing shared. A successful fetch yields `url`, `status` and `content_length`. A caught `requests.exceptions.RequestException` yields `url` and `error`. The presence of that last key is what `scrape_urls()` uses for sorting:

```python
if "error" in result:
    failed_urls.append(result["url"])
else:
    results.append(result)
```

The method producing these dicts is `fetch_url()`, part of the fixed Python `WebScraper` class. Claude Sonnet 4.6 (`claude-sonnet-4-6`) supplies that class during its code review in the Claude Cookbook memory tool tutorial, published May 22, 2025.